**First steps when repointing the default workspace**

*Deploy plan: save the new workspace on our Linked billing app, then immediately kick off a bulk token refresh. Anything to do before or between?*

Both. The default workspace is where requests with a customer's own access token run, and the Linked billing beta expects this order:

1. Confirm that the operator service account, which bills customers for the app, is a member of the new workspace.
2. On the **Client authentication** tab, click **Change workspace**, select the new workspace, and click **Save**.
3. Wait a few minutes for the change to reach `auth.claude.com`.

Hold the bulk refresh until that wait is over, because an earlier refresh can return tokens that still run in the earlier workspace. Leave that workspace unarchived for now.